To call the Zoom API with a Bearer token on its own account, a backend first needs a response containing `access_token`, `expires_in`, `scope` and `token_type`. It gets one by POSTing a form-encoded body (`Content-Type: application/x-www-form-urlencoded`) to `https://zoom.us/oauth/token`. The Zoom plugin for Claude, a partner-built plugin in anthropics/knowledge-work-plugins, sketches the request like this:

```
POST /oauth/token
grant_type=account_credentials
account_id={ACCOUNT_ID}
Authorization: Basic {CLIENT_ID:CLIENT_SECRET}
```

The `CLIENT_ID:CLIENT_SECRET` pair in the header is base64-encoded. This exchange is the token step of Server-to-Server (S2S) OAuth.